A library consortium's IT developer wants a weekly digest of device changes and extra verification attempts among staff. The digest covers head office well, yet librarians whose addresses end in a town council's domain never appear in it.

Both event families belong to the member's account in the Activity Feed of Claude's Compliance API. Trusted-device events are `trusted_device_enrolled`, `trusted_device_credential_rotated` and `trusted_device_revoked`. Step-up verification events are `step_up_authentication_succeeded`, `step_up_authentication_failed` and `step_up_credential_enrolled`. All six have a `null` `organization_id`, and the feed records them only when the consortium's parent organization has verified the member's email domain. The town librarians are absent because their domain is unverified. The digest must use a parent organization key, and it will include those librarians only from the moment their domain is verified. If the parent requires SSO, verification imposes it on that domain too.